**Q: Where do Caffeine apps run?**

On the Internet Computer, abbreviated ICP. Caffeine, the AI app builder with a connector in the Claude marketplace, deploys every app you build onto ICP. Caffeine's listing describes the Internet Computer as "a sovereign, serverless cloud that stays under your control," and it summarizes the offering as "Tamperproof, sovereign infrastructure for AI-built software." The app builder sits on top of that infrastructure: you describe an app in plain language, Claude and Caffeine build it, and the result is hosted on ICP without you setting up any servers.